An operations administrator at an architecture studio has been copying a multi-tab project brief into Word by hand, one tab at a time, and wants a script to do it.

The brief is a Claude Doc, an Artifact whose `artifact_type` is `claude_docs`, so the Compliance API's Download Code Artifact Content endpoint can return its text as Word files. The request must set `multi_file_format=zip`:

```bash
curl "https://api.anthropic.com/v1/compliance/apps/code/artifacts/$ARTIFACT_ID/content?multi_file_format=zip" \
    -H 'anthropic-version: 2026-10-21' \
    -H "Authorization: Bearer $ANTHROPIC_COMPLIANCE_API_KEY" \
    -o brief.zip
```

The ZIP holds one Word file per text tab, in tab order. Each is named `NN-<tab id>.docx`, with `NN` counting from `01`, so sorting by that number restores the order. A Doc with only one text tab yields a single file, `01-document.docx`. Her script should not look for a `files.json` index, because a Claude Doc's ZIP has none.